**Keeping an MCP App readable outside a host**

An MCP App widget styled for Claude takes its fonts, colors and border sizes from CSS custom properties that the host provides at runtime. The same widget may be rendered outside a host, and it should stay readable there too. The way to get that is to write a default of your own after the variable name, which CSS calls the `var()` fallback:

```css
body {
  font-family: var(--font-sans, system-ui, sans-serif);
}
.card {
  border-radius: var(--border-radius-md, 8px);
}
```

In these rules, `system-ui, sans-serif` and `8px` are the fallbacks for Claude's `--font-sans` and `--border-radius-md`.